Suppose an async tool call on the Claude API reported progress three times before the conversation was summarized by threshold compaction (beta, `compact_20260112` edit). The first two reports don't settle whether the call was finished at the `compaction` block; the third does. For message threads, the place to look is your local record of all sent messages, the trigger-reaching request included. The check comes after inspecting the block's `content` and ahead of the create request. The marker of an unfinished call is `status: "running"` on its most recent `tool_result` block.